**Bringing a stuck Slack thread up to the current setup**

An older Claude Tag thread that keeps failing needs a session built on the organization's present configuration. One way is to begin another thread, repeat the request, and include a link to the earlier thread for context. To stay where you are, have Claude archive the stuck session and launch a fresh one, which can still read the thread's messages. The command for that, sent in the thread, is:

```
@Claude !restart
```